A coding-bootcamp platform creates a Claude workspace for each new cohort, and its script retries any failed call. After one run, the operator finds two workspaces for the same cohort. The logs show that the first create call returned `workspace_created_incomplete` and the script sent it again.

In the Claude Platform Admin API, when setting up workspaces with customer-owned storage under Enterprise Frontier Safeguards (beta), that code means the workspace already exists. A second create request makes a second workspace, so the retry logic should never resend on this code.

The script should follow the response's message instead. Usually the message says to update the workspace that `error.details.workspace_id` names. An exception covers organizations with Legacy Zero Data Retention (ZDR): when the message says to update, they archive that workspace and create a new one.